On Claude Platform, traffic outside Enterprise Frontier Safeguards (EFS) goes through a workspace without EFS. A company serving Claude to its end customers on Amazon Bedrock gets the same result with no extra container. This fits customers who never used EFS, and it is the first step when a customer leaves EFS or loses approval, before repeating the project enrollment with `--opt-in disabled`. In both cases the Bedrock method is to send requests without a project.